# The Credential Endpoints of the Beta Claude API for Vaults

In the beta Claude API for vaults, every credential is addressed through the vault that holds it. All seven credential endpoints begin with `/v1/vaults/{vault_id}/credentials`, and they fall into three groups according to what follows that prefix.

The first group uses the prefix alone and works on the vault's collection of credentials. A `POST` creates a credential, and a `GET` lists the credentials in the vault.

```
POST /v1/vaults/{vault_id}/credentials
GET  /v1/vaults/{vault_id}/credentials
```

The second group adds `{credential_id}` and works on one credential. Three operations share this path, and the HTTP method tells them apart: `GET` retrieves the credential, `POST` updates it, and `DELETE` deletes it.

```
GET    /v1/vaults/{vault_id}/credentials/{credential_id}
POST   /v1/vaults/{vault_id}/credentials/{credential_id}
DELETE /v1/vaults/{vault_id}/credentials/{credential_id}
```

The third group appends an action name after the credential's ID, and both of its endpoints take `POST`. The `archive` suffix archives a credential, which is an endpoint of its own and separate from deletion. The `mcp_oauth_validate` suffix validates an MCP OAuth credential.

```
POST /v1/vaults/{vault_id}/credentials/{credential_id}/archive
POST /v1/vaults/{vault_id}/credentials/{credential_id}/mcp_oauth_validate
```

Four of the seven endpoints therefore use `POST`: create, update, archive and validate. Two use `GET`, namely list and retrieve, and only deletion uses `DELETE`. With `POST`, the path decides the operation, since a request to the collection path creates a credential while a request to a path ending in `{credential_id}` updates an existing one.